The sole engineer of a grant-application drafting tool wants one systematic review of why it costs so much, rather than another afternoon of guessing at individual calls.

The claude-api skill has a command for this:

```
/claude-api cost-optimize
```

It runs a holistic cost pass over the project's Claude API usage: request shape, caching, loop structure, output, batching, effort and model. The workflow opens by establishing scope, quality bar and baseline. Scope is the files or directories named in the request, or otherwise every place that calls the Claude API. The quality bar is the project's eval, test suite or outcome checks. The baseline is cost per task. The pass is interactive, asking the engineer when context is missing or a step would spend real money, and it ends with two deliverables: the cost profile and the changes.